Field technicians who repair elevators type questions into a tablet app: sometimes a part number lookup, sometimes a fault with several possible causes. The backend uses Microsoft Foundry (hosted on Azure), and its developer wants a model there that answers lookups quickly yet works carefully through faults.

That behavior is adaptive thinking, in which Claude weighs each request's complexity and determines whether to think and for how long. On Microsoft Foundry (hosted on Azure) it is available through the Messages API on seven models:

1. Claude Opus 5.5
2. Claude Opus 5
3. Claude Opus 4.8
4. Claude Sonnet 5.6
5. Claude Sonnet 5.5
6. Claude Sonnet 5
7. Claude Haiku 5.5

The developer chooses from those seven. In the Messages API adaptive thinking is on by default; where a model has it off by default, setting `thinking` to `{"type": "adaptive"}` enables it.